**Which tools work with TestDino's plugins**

A team checking whether its toolchain fits can compare it against three categories. On the testing side there is Playwright, on the pipeline side there are GitHub Actions / CI/CD pipelines, and on the assistant side there are MCP-compatible AI agents (Claude Code, Cursor, Codex). Together these form the Supported Integrations list in the README of TestDino Plugins.